Anthropic's Detection Platform Engineering team found that the accuracy of CLUE (Claude Looks Up Evidence), its detection and response platform, was harder to quantify than its speed. The team reviewed CLUE's dispositions, the verdicts it assigns to alerts such as false positive or true positive, and tracked disagreements. At the time of Anthropic's article on CLUE, the team was still building the feedback loops needed to understand how often Claude catches something analysts would have missed, and vice versa.